**Bringing in plugin folders after a session has started**

An application built on the TypeScript Agent SDK lists its plugin folders in the `plugins` option at startup, but it may need another folder once the query is running. From Agent SDK v0.3.301 and Claude Code v2.1.301 onward, the running query accepts extra folders: describe each one as an `SdkPluginConfig` entry with an absolute `path`, and hand the list to `reloadPlugins()` under the name `addPlugins`. The session's existing plugins are reloaded in the same pass that loads the newly listed folders.